`schema_enforcement_failed` is a `stop_reason` value in Claude API responses. It reports that the model's output never matched the schema that the developer supplied. The correct handling has two parts: discard the output, and run no tools from that response. In the Python SDK, the check is a comparison of `response.stop_reason` against the string `"schema_enforcement_failed"`.